**Side-by-side comparison: ways to carry a Claude prompt cache across a pause**

A prompt cache entry on the Claude API holds a request prefix for a limited lifetime, its TTL, which defaults to 5 minutes. When requests sharing the prefix start further apart than that, these are the options.

| Option | Mechanism | Fits |
|---|---|---|
| 1-hour TTL | `"ttl": "1h"` in `cache_control`; writes cost 2× base input | Start-to-start gaps of 5–60 minutes, the one window where that write price pays off |
| Keep-alive | 5-minute TTL, previous request re-sent with `max_tokens: 0` before expiry | The same gaps on Claude Fable 5.2, Claude Fable 5.1, Claude Mythos 5.2 and Claude Mythos 5.1 |
| Scheduled re-warming (pre-warming) or a cold miss | Warm the entry on a timetable, or let the next request miss | Gaps beyond an hour, where neither TTL helps directly |

**Why the first two rows split by model.** Cache reads are priced at 0.1× base input on most models and 0.05× on Claude Opus 5.6, Claude Opus 5.5, Claude Sonnet 5.6 and Claude Sonnet 5.5. On the four Fable and Mythos models they drop to 0.025×. At that rate a miss hurts much more relative to a hit, and keep-alives usually undercut the doubled write. Pauses that regularly approach an hour reverse the result.

**What rules the keep-alive out.** `max_tokens: 0` is refused in the same combinations as it is for pre-warming. Three of them can come up on these Fable and Mythos models: `stream: true`, structured outputs and Batches. Forced `tool_choice` and `thinking.type: "enabled"` never become an issue, since these models answer both with a 400 in any request. Streaming can be switched off for the keep-alive. Structured-output and batch requests use the 1-hour TTL.